**Q: I've avoided capping the advisor because our tasks are hard and I expect quality to drop. Is that caution justified?**

Anthropic's testing suggests trying a cap. For the Messages API advisor tool (beta), which gives an executor model guidance from a stronger advisor model, the recommended starting point is `max_tokens: 2048` on the tool definition. On a hard reasoning benchmark, that setting made mean advisor output about 7x smaller than with no cap, truncated almost no calls, and showed no detectable loss in quality.

The cap does more than cut text off: the server passes the advisor its remaining-token budget, and the advisor shapes its response to fit. The benchmark had 40 samples per configuration, so confirm the result on your own workload.